Anthropic's financial services guide to building autonomous AI agents advises institutions to start small when adopting agents. Its recommended sequence is: "Pick one specific pain point, prove the value, then expand." The guide says that the teams seeing real results are not trying to transform everything overnight and are instead building confidence with targeted wins.